If you want Claude Cowork to work directly in the tools where your team's discussions happen, it needs access to them, and that direct access makes Claude more powerful. The user decides which permissions and access Claude receives. The way to grant it when setting up the thread-to-decision workflow, which records decisions from long conversations in a log, is to add a connector, one per tool that Claude should use.